# How to Update an Existing Custom Skill for Claude with the Anthropic Python SDK

A custom skill is a package of files that teaches Claude an organization's own workflows and domain knowledge. Once a skill has been uploaded, an update takes three steps: enhance it, create a version, and test it. The Claude Cookbook notebook "Building custom Skills for Claude" (published October 15, 2025) follows this order for its Financial Analyzer skill.

**Step 1: Edit the local files.** Make the change in the skill's directory on disk. For the Financial Analyzer, that means editing `interpret_ratios.py` inside `analyzing-financial-statements`.

**Step 2: Upload the directory as a new version.** Pass the ID of the skill that you already uploaded, together with the directory's files. The Skills API is generally available in SDK 2.x, so `client.skills` needs no beta header.

```python
from anthropic import Anthropic
from anthropic.lib import files_from_dir

client = Anthropic(api_key=API_KEY)
skill_path = str(SKILLS_DIR / "analyzing-financial-statements")

version = client.skills.versions.create(
    skill_id=financial_skill_id,
    files=files_from_dir(skill_path),
)
```

Here `SKILLS_DIR` is the folder that holds your skill directories. `files_from_dir` takes the path of a skill directory and produces the value for `files`. The notebook hands it the whole directory, even though only one script changed.

**Step 3: Test the new capability.** Write a prompt that depends on what you added. After adding healthcare benchmarks, the notebook sends a healthcare company's financials through `test_skill`, its own helper function, using the same skill ID as before. `MODEL` holds the model name, which defaults to `claude-sonnet-5-5` in the notebook.

```python
response = test_skill(client, financial_skill_id, healthcare_test_prompt, MODEL)

for content in response.content:
    if content.type == "text":
        print(content.text)
```

Only the content blocks of type `text` are printed, and they carry Claude's analysis.